A company can bring people into Claude Enterprise either at the moment they first sign in or in advance from its directory. Creating the member on first sign-in is called just-in-time (JIT) provisioning. Sending members over beforehand, together with their group memberships, is called directory sync, or SCIM. Whichever the company prefers, the path goes through its identity provider.